**Walkthrough: a one-afternoon prototype of context editing, then a handoff**

Priya wants to try context editing, a beta feature of the Claude API, from a small test page on her laptop, using the Anthropic TypeScript SDK. Betas are made available ahead of general release for testing and early feedback.

She begins with the credential. For debugging in a browser on her own computer, she creates a Developer API key scoped to one workspace that has no production data in it, and she chooses a short expiration while creating the key.

Next comes the client. The SDK disables browser use by default so that credentials aren't exposed, so she opts in with `dangerouslyAllowBrowser`. The call goes through `client.beta`, the property that gives access to most beta API features, and lists the feature's beta header (its identifier) in `betas`:

```typescript
const client = new Anthropic({
  apiKey: shortLivedDevKey, // Priya's own variable holding the test key
  dangerouslyAllowBrowser: true
});

const response = await client.beta.messages.create({
  model: "claude-opus-5-6",
  max_tokens: 1024,
  messages: [{ role: "user", content: "Suggest a name for a bakery." }],
  betas: ["context-management-2025-06-27"]
});
```

Had the request failed with a 401 error, she would have checked organization and workspace settings, because some of them, zero data retention (ZDR) for example, block browser requests even with the option enabled.

A colleague then asks her to host the page for the team. Priya first moves the `client.beta.messages.create()` call to a back end and removes `dangerouslyAllowBrowser`. Being internal doesn't make the page safe: anyone able to open it could copy the key from its code and use it for everything the key allows.